Which action did Claude Opus 5.6 request, and what must the result carry? An agent loop answers both questions for every `tool_use` block that comes from the `computer_toolset_20260801` computer use toolset. For the action, `input.action` is the wrong place, and the block's `name` is the right one (C# and Go write `Name`). For the result, copy over the originating block's `toolset_name`, which Java and PHP call `toolsetName` and which C# and Go call `ToolsetName`.